**Getting a Slack summary you can verify**

A summary is checkable when its limits are stated up front. Phrases such as "since Monday," "in this thread" and "grouped by topic" each supply a limit: the first is a time window, the second restricts the work to one thread, and the third sets a grouping. Including one of these is what marks a good one-off recap prompt when you ask @Claude through Claude Tag to catch you up in Slack.